Which credentials need rotating before the upgrade? The lone ops engineer at an audiobook publisher asks this about the chapter-tagging agents that run on self-hosted Claude Managed Agents. Upgrading doesn't cancel anything: a secret that an earlier release exposed stays valid until you replace it.

Three cases involve environment keys (`sk-ant-oat01-...`), and all can be fixed before the upgrade:

- **A key given to `cma-server-admin` in place of an ID:** It might be in the server log. Search your logs and replace each environment key that you find.
- **The server API key in an environment variable on your own worker:** Agents can read it. Remove it, then replace it and your environment keys.
- **Your own workers use the `srt` sandboxing script:** Sandbox code could read the environment key. Set up the script and its policy again, then replace the key.